`outputConfig:` is where Anthropic PHP SDK code sets effort, and effort is how thinking depth is adjusted on Claude Opus 5.5, Opus 5.6 and Sonnet 5.6. The `thinking:` argument cannot do that job on these models, since a thinking budget and disabled thinking each produce a 400:

```php
// Both rejected on Opus 5.5, Opus 5.6 and Sonnet 5.6
thinking: ['type' => 'enabled', 'budgetTokens' => 2048],
thinking: ['type' => 'disabled'],
```